**The API accepted "Export 31 is still running. Finished: 900 rows" as one block, but Claude called `wait` instead of reporting. Shouldn't accepted mean correct?**

Acceptance only means the request is valid. With async tools on the Messages API, suppose you left a response out of `messages`, your last `user` message holds the call's first running result, and the final result arrives. The API does take one block with the text of both, but wording that says the work is still running can lead Claude to call `wait` and not report the outcome.

Replace the block with the final result alone, and carry over whatever identifies the work, such as the job ID:

```json
{ "type": "tool_result", "tool_use_id": "toolu_01", "content": "Export 31: finished, 900 rows" }
```

The message's other blocks stay unchanged.